**Sorting a decision letter with Claude**

Every revision starts with working through a decision letter, and an AI is good at sorting long text. Claude can be instructed to place each comment verbatim in its own table row, with numbers like R1.1 and R1.2, to cluster comments making the same request, and to label each as new analysis, a text change or a rebuttal, with a blank column left for the author's response. Verbatim wording lets the author compare the table with the letter. Claude Academy's AI Fluency for Scientists (beta) course calls this example skill "reviewer comments."